A code review tool needs to send a whole repository, roughly 450k tokens, to Claude Opus 4.6 in one request. The developer assumes that an input this large needs a special opt-in header and a separate line in the cost forecast, so she has been splitting repositories into pieces under 200k tokens.

The splitting is unnecessary on this model. The context window is the amount of text that a model can work with in a request, and on March 13, 2026 the 1M token context window left beta for Claude Opus 4.6 and Claude Sonnet 4.6. Requests over 200k tokens work automatically on these two models, with no beta header. She sends the 450k-token repository as an ordinary request. Pricing is standard, so the forecast uses normal rates. Claude Sonnet 4.5 and Claude Sonnet 4 were not part of this change.